`IZoomVideoSDKCmdChannel` is the command channel of the Windows Zoom Video SDK, a singleton returned by `sdk->getCmdChannel()`. It carries custom data: `sendCommandToAll` sends it to everyone and `sendCommand` sends it to a single user. According to the video-sdk skill in the Zoom plugin from Anthropic's knowledge-work-plugins repository, commands are received in the delegate callback `onCommandReceived`, whose parameters are the sending user and the command.

```cpp
IZoomVideoSDKCmdChannel* cmdChannel = sdk->getCmdChannel();

cmdChannel->sendCommandToAll(L"custom-data");
cmdChannel->sendCommand(user, L"private-data");

// Events arrive in delegate
void onCommandReceived(IZoomVideoSDKUser* sender, const zchar_t* cmd) override { }
```